"koalafix" is one of the two skills in the KoalaFix plugin on the Claude marketplace. Its listing describes it as the team's shared memory in KoalaFix. That memory holds four kinds of content: facts, decisions, conventions, and who is working on what. Every item carries a record of who checked it and when the check was made.